How does an agent in Claude Managed Agents (beta) come to find an uploaded spreadsheet at a path such as `/sales.csv`? The session mounts it there at creation. With the Python SDK, you pair the uploaded file's ID with the desired mount path in a dictionary and put that dictionary in the `resources` list:

```python
session = client.beta.sessions.create(
    agent=agent.id,
    environment_id=environment.id,
    async_tools={"type": "enabled"},
    resources=[
        {"type": "file", "file_id": file.id, "mount_path": "/sales.csv"},
    ],
)
```

Here `file` came from `client.beta.files.upload`, and `agent` and `environment` already exist.